Whether a developer has to ask for long histories to be condensed depends on which Claude product runs the conversation. A Claude Managed Agents session needs no request for it, since its history is always compacted so that it stays inside the context window. A chat built on the Messages API gets the automatic summarizing only after opting in. The opt-in is an entry of type `compact_20260112` in the request's `context_management.edits` list, sent with the `compact-2026-01-12` beta header. This feature, in beta on select models, is threshold compaction.